**Looking up project tag keys, including archived ones**

An archived project tag key can still be read through the Claude API: retrieval by ID returns a key in either state. The beta Organization endpoint for this is Get Project Tag Key.

```
GET /v1/organizations/apps/project_tag_keys/{project_tag_key_id}
```

Someone who wants a listing of the organization's tag keys instead, ordered from newest to oldest, calls List Project Tag Keys:

```
GET /v1/organizations/apps/project_tag_keys
```